Chats, tasks, and Code sessions that won't start in Claude Desktop on third-party (3P) can be the result of a blocked download. A device needs the VM workspace bundle and the Claude CLI binary first, and app updates frequently bring new versions of one or both that must be fetched again. The offline installer variant avoids the problem by shipping both in the installer package. On other devices, confirm that the firewall allows `downloads.claude.ai`, the host both components come from.